**Q: My last change to our Claude app raised the eval score, but I honestly can't say why. A win is a win, isn't it?**

An unexplained gain is as likely to be noise or a measurement artifact as a real improvement. In hill-climbing, the loop of changing the app and re-running a fixed eval, every score delta should be tied to a behavior that accounts for it.

Two kinds of evidence work well. One is a shift in how often the mechanism you changed engaged. The other is specific flips in the traces, meaning particular cases whose outcome changed in a way you can point to in the run records.

Look for either before building on this round. If you can't connect the delta to a mechanism, distrust it.